A project and a workspace ID are what the Anthropic CLI (`ant`) needs to work with Claude Models on Google Cloud (Anthropic managed). Running `ant auth login` isn't part of the setup, and a different credential present on the machine may take precedence over the Google Cloud values. Supply the pair per command with `--google-cloud-project` and `--google-cloud-workspace-id`, or export them:

```sh
export ANTHROPIC_GOOGLE_CLOUD_PROJECT="<project>"
export ANTHROPIC_GOOGLE_CLOUD_WORKSPACE_ID="<workspace id>"
```